**Q: What does "Test connection" prove for Inference hooks, and what does it leave unproven?**

In Claude Enterprise Inference hooks, the test sends a synthetic prompt to the URL and headers currently in the form, not the saved ones, so re-enter stored header values first. A successful result tells you whether your AI security server answered allow or deny. That is useful before you enforce: a server whose default is to deny everything shows itself here.

The test includes no file frame, the kind of request used for the beta file checks on uploads. Getting a verdict back shows only that the server answered. It is no evidence that the server inspects file frames or accepts large request bodies.